Choosing an AWS profile with the `--profile` flag or an `AWS_PROFILE=` prefix keeps the command inside Claude Code's Bash sandbox, even if `excludedCommands` contains `aws *`. Since the sandbox hides saved AWS credentials by default, such a command can still report that they are missing. It needs the relevant paths opened within the sandbox, which also opens them to all other sandboxed commands. The settings for that are the sandbox's `allowRead` and `allowWrite` lists under `filesystem`.